A music-theory tutor built on Claude jumps sharply on its eval after one prompt revision, and the team wants to announce the gain. An automated grader produced the scores, and no one has reread its verdicts.

A score reflects the grader as well as the app, so grader errors can make an improvement look larger than it is. In one measured case, re-grading shrank a claimed +9-point win to +3. That figure describes a single case and does not predict the correction for the tutor, which has to be measured on the team's own eval.

The team audits the grader before believing the number. It pulls the graded answers for both the old and the new prompt, re-grades them, and computes the difference again. The re-graded difference is the one to weigh when deciding whether the revision should be adopted.